**Findings of the support-desk prompt evaluation (Anthropic)**

The support-desk evaluation is a run in which Anthropic compared prompts carried over to a newer Claude model with audited versions of those prompts. The unaudited ones cost noticeably more per ticket on the newer model, and accuracy did not change. Anthropic's explanation is that prompt text written for an older model makes a newer one over-work. After auditing, the prompts were cheaper to run, and in one of the migrations they were also more accurate. The result is directional rather than a guarantee, and Anthropic's Cost Optimization page holds the current figures.